A middle-school teacher has last week's quiz scores on her desk. She asks Claude to adapt a lesson on proportional relationships and is surprised that it does not demand those scores up front. When does that information come in?

Under the math reference of the `k12-lesson-differentiation` skill (GitHub repository anthropics/k12-teacher-skills), Claude asks its formative-assessment (FA) follow-up after the tiered plan is delivered, not before. She first receives the default plan, and then Claude asks:

> "Do you have any exit ticket results, diagnostic scores, or notes on where students got stuck — for example, whether they understood the concept but lost the procedure, or seemed confused about what the concept means?"

That is the moment to share her quiz scores, along with any notes on whether students grasped the idea but fumbled the steps or misunderstood the idea itself.